A concert-ticketing agent on Claude Opus 5.6 unlocks a seat-swap action only after purchase, by sending a longer `tools` list. It also pulls venue actions from a partner's server through the MCP connector. Both can trigger a "bound to a different conversation" 400 error.

The reason is the prefix check: when a `thinking` block comes back, the Claude API verifies that the `system` prompt, `tools`, and earlier messages haven't changed. Two beta features address the two cases.

For the seat-swap action, the agent adds or removes tools in a system message instead of editing `tools`. This needs the beta header for the platform in use, and it keeps prompt cache hits. For the partner's server, the developer pins the MCP tool list. Without a pinned list, a change that the partner makes to its server's tools can fail the check.